Bedrock sign-in and session handling in Claude Desktop third-party (3P) deployments received three fixes in v1.11187.4 (2026-06-05). First, SSO sign-in stopped failing behind corporate proxies that intercept secure traffic. Second, expired SSO tokens refreshed automatically, where they had been prompting a new sign-in every hour. Third, resumed sessions no longer failed on their first message.